Keeping Claude's earlier reasoning available across a multi-turn conversation is possible even when that reasoning came back encrypted and unreadable. An application using extended thinking with Claude on Google Cloud's Vertex AI can place the unreadable block in the messages of later turns, and Claude retains the context of what it reasoned before. The block in question, produced when safety systems flag the thinking, is the redacted thinking block.